**Do I need to fire off real Messages API traffic to find out whether my new Claude OpenTelemetry destination is wired up?**

No, the Claude Console has a test for this. When you save a destination, its page opens, and there you click **Send test**. A message then reports one of two outcomes: the destination received the test span, or the delivery failed, along with how it failed. Follow that with a check on the receiving side. Open your observability platform and confirm that a span named `anthropic.test` arrived.